**When an ip-legal skill's output feels wrong**

An IP lawyer who gets output that feels off from one of the ip-legal skills is advised to suspect a position in their practice profile, the document recording how their practice operates. The advice says this is usually the cause and that the output itself identifies the position to adjust. It comes with a broader promise that the profile improves with use. Claude is instructed to deliver both points after writing the profile, in a note titled "Your practice profile learns," which closes the cold-start-interview skill of the ip-legal plugin in Anthropic's claude-for-legal repository.